**Settings levels in `sources` of `anthropic_beta_claude_tag_slack_channel`**

`sources.enabled`, `sources.environment_id` and `sources.guest_policy` are read-only attributes of `anthropic_beta_claude_tag_slack_channel`, the resource for a Slack channel set up for Claude Tag in the Anthropic Terraform provider (public beta). Each one reports the settings level that the setting of the same name comes from. All three contain an identical set of six read-only nested levels:

```text
default
slack_channel
slack_default
slack_grid_channel
slack_parent_channel
slack_workspace
```